`sandbox.enabled` and `sandbox.autoAllowBashIfSandboxed` are two Claude Code settings that, when both are `true` in a settings file, turn on the built-in Bash sandbox in auto-allow mode. They are the settings-file alternative to running `/sandbox` in a session and selecting auto-allow. The Bash sandbox is available on macOS, Linux, and WSL2, and some commands still prompt even in auto-allow mode.